**Steps to lock Zoom RTMS video onto one specific person?**

Use the single individual participant video pattern, added to Zoom RTMS in March 2026. The Zoom plugin for Claude in anthropics/knowledge-work-plugins gives the configuration rules in its RTMS media-types reference:

1. Set the video `data_opt` (the data option field) to `VIDEO_SINGLE_INDIVIDUAL_STREAM`.
2. Subscribe to `PARTICIPANT_VIDEO_ON` / `PARTICIPANT_VIDEO_OFF`.
3. Send `VIDEO_SUBSCRIPTION_REQ` with the `user_id` of the participant you chose.

A new subscription overrides the previous participant stream, so sending a request for a second `user_id` replaces the first person's video and does not add to it. RTMS currently supports only one individual participant video stream at a time.